`MessageNewParams`, `ToolUnionParam` and the other Anthropic Go SDK types with `Param` in their names are parameter types, designed only for outgoing Claude API requests. They marshal to JSON correctly but do not fully support round-trip deserialization. Unmarshaling JSON into one and marshaling it again can lose values, and no error is raised. The losses include keys that the struct doesn't define, unknown variants of most unions, and explicit nulls on fields that aren't a `param.Opt[T]`, the type of most optional primitives.